# Paused versus archived, compared point by point

Two states keep a Claude Managed Agents scheduled deployment (beta) from starting sessions on its cron schedule. They differ mainly in what remains possible afterward.

| | Paused | Archived |
| --- | --- | --- |
| Python SDK call | `client.beta.deployments.pause(deployment.id)` | `client.beta.deployments.archive(deployment.id)` |
| Schedule | Held until unpaused | Ended |
| Way back | Unpause | None: the state is terminal and the deployment cannot be modified |

Pick pause whenever the schedule should return later. A paused deployment also still accepts manual runs:

```python
run = client.beta.deployments.run(deployment.id)
```

This call opens a session at once, outside the schedule, and writes a deployment run (the record of one attempt) whose `trigger_context.type` is `"manual"`. Use it to test a deployment before committing to its schedule.

**Reaching the archived state indirectly.** Work on the agent can archive a deployment without any call to `archive`. If the agent is archived, the deployment is archived in that same operation. If the agent is deleted, the deployment is archived later, when the next scheduled trigger finds the agent missing. No deployment run is written in either case, so the run history shows no failure to explain the stop.

**An action that reaches neither state.** On Claude Models on Google Cloud (Anthropic managed), revoking the Google Cloud access of the person who created a deployment leaves it running. Only pausing or archiving the deployment stops it.